**Q: I kicked off a deployment with the Anthropic Python SDK. How do I look up that run afterwards, or see all my runs?**

Use the beta resource `client.beta.deployment_runs`, which has two methods. To fetch one run, call `retrieve(deployment_run_id)`. It sends GET /v1/deployment_runs/{deployment_run_id} and returns a `BetaManagedAgentsDeploymentRun`. To see many runs, call `list(**params)`, which sends GET /v1/deployment_runs and returns `SyncPageCursor[BetaManagedAgentsDeploymentRun]`.

```python
# client is your Anthropic Python SDK client
run = client.beta.deployment_runs.retrieve(deployment_run_id)
runs = client.beta.deployment_runs.list(**params)
```

Deployment runs sit directly under `client.beta`, not under `client.beta.deployments`. The method that triggers a run is on the other resource: `client.beta.deployments.run(deployment_id)`, which also returns a `BetaManagedAgentsDeploymentRun`.